**An extra field that the schema never defined**

A booking tool in a Claude API application defines `date` and `city`, but a call comes in with a `priority` field as well. Nothing in the schema mentions it. Over-generation by the model, with no strict mode in place, is the likely explanation. Confirm that the schema belongs to the subset supported by strict mode, and if it does, add `strict: true` to that tool's definition.